**The Opening Sequence of the Early Reachability Audit**

The Early Reachability Audit is stage 2 of the attack-surface-analysis pipeline in Anthropic's Claude Security plugin for Claude Code. Before it walks any code path in search of code reachable ahead of authentication, victim interaction or a protocol transition, it settles its groundwork in order.

**First, the pin.** Step 1 opens by having Claude record the pin that its starting instructions give. Every reachability claim made afterward is relative to that pin.

**Next, the handoff check.** Stage 1 of the pipeline may have left a handoff. If so, its pin is compared with the audit's own pin before anything else in it is used.

**Then, the scope of code.** Still in step 1, the audit fixes which code counts. Code that is optional at compile time is included whenever any shipped or supported build enables it. The build variant is recorded in the same way as the configuration options that a path requires.

**After that, the authentication boundary.** Step 2 turns to the code to find where an unauthenticated peer becomes an authenticated one. Each authentication mechanism gets its own exact location, written as file:line.

**Also in step 2, the interaction boundary.** For client or agent targets, the audit notes which input paths run with zero victim interaction and records the code that receives the input.

**Only then, the walk.** Step 3 traces forward from each entry point and records the sensitive or complex paths that execute before those boundaries.